**What happens when a request setting changes mid-conversation**

A tool-using conversation on the Claude API spans many requests, and several failures trace back to a value that differed between two of them. Each kind of change has its own consequence.

*Changes that cost cache hits.* When every request misses the prompt cache, the likely explanation is that `tool_choice`, the thinking configuration or `output_config.effort` keeps varying. Thinking configuration and effort level should be fixed for as long as the cached conversation lives. For `tool_choice`, either hold it steady or set the `cache_control` breakpoint earlier than the variation point. A tool prepended to the tools array partway through also breaks the cache. Declaring that tool up front with `defer_loading: true`, and letting tool search load it inline, avoids the later edit to the array.

*Changes that invalidate thinking blocks.* On a model with preserved thinking, sending a thinking block back after altering the system prompt, the tools or a message before that block returns `The block is bound to a different conversation`. Dropping the invalid thinking blocks lets the conversation go on. Appending updates, and leaving already sent content unedited, prevents the error.

*Changes that strand a server tool.* Removing a tool definition while that server tool is waiting to run yields `was found without a corresponding ... block`, ending in ``but no `<name>` tool was provided`` (with the tool's name, such as `web_search`) or `is not available after the last message`. Restore the earlier `tools` array, plus the same `mcp_servers` for an MCP tool.

*Changes that arrive too late.* `disable_parallel_tool_use` has to be on the request that returns `tool_use`. Added to a later request, it does nothing to calls that were already made, and so it looks ignored.